**Self-test: five questions on declined requests and fallback on Claude Platform**

In these questions, a refusal is a request that a Claude model declines, and a fallback model is one that takes the request over afterward.

**1. A nightly job uses batches and has no chat interface. Can its author skip refusal handling?**
No. Refusals can turn up in batches, and also in threads, compaction and Managed Agents. Anthropic documents how a refusal appears in each of the four.

**2. Two refusals arrive with different category values. Does one piece of advice cover both?**
Look each value up separately. Anthropic gives its handling guidance category by category, so the value on a refusal is what selects the advice.

**3. Is it always enough to change `model` and resend the identical request?**
No, other parts of the request may have to change first. `speed` is one instance: in a retry that you write yourself, you delete it to run at standard speed, and you keep it only if you have fast mode on the fallback model, with any beta that it needs.

**4. A user's request was refused, and your code retried it on a second model. Which model gets the user's next message?**
Under the pattern in Anthropic's example "Retrying a refused request on another model", the second model does. The conversation stays where the retry sent it.

**5. What are the fields of a refusal, and at what point does one arrive? Name the reference that answers this.**
"Refusal responses" covers both the fields and the timing.